Stale or incomplete answers to an asynchronous task's requests each have defined handling on an MCP server. An answer to a request that was superseded, was answered earlier, or was never issued SHOULD be ignored, since its key is not outstanding. A batch that covers only some of the outstanding keys MAY be accepted, at the server's option. Both rules concern the `inputResponses` field of a `tasks/update` request in SEP-2663, the Model Context Protocol Tasks Extension proposal of 2026-04-27. That document preserves the accepted design, and the current specification governs where they differ.